**Q: Reviewing a pull request that adds Anthropic's provider to our root Terraform configuration. What should the declaration look like, and what do I check?**

It should match this shape:

```hcl
terraform {
  required_providers {
    anthropic = {
      source  = "anthropics/anthropic"
      version = "~> 0.3.0" # replace with the newest minor version on the Registry
    }
  }
}
```

Confirm that `source` reads exactly `anthropics/anthropic`, the one official address. Then look at `version`: `~> 0.3.0` is an example, and the author should have replaced it with the newest minor version listed on the Terraform Registry. Keep in mind that the Anthropic Terraform provider is in beta, so breaking changes are expected.